**Starting over with a dog-walking app's secrets**

Messy naming tempts a dog-walking app's developer to archive the whole vault of stored credentials and rebuild it, all from a script in a `limited` cloud sandbox on Claude Managed Agents (beta).

The first half would go through. With the session's organization's key, reading, archiving and deleting vaults and vault credentials are unaffected. (Another organization's key gets 403 on reading or archiving them, in stages from December 14, 2026.)

The danger is in what follows. Once the vault is archived or deleted, each credential in it can't be used again, and the same holds for a single archived or deleted credential. Creating the replacement from the sandbox can fail with any key, leaving the agent with nothing usable. The developer should make both calls, the archive and the create, from their own machine, CI or servers.